**Report Skill: output format changes, charts are sometimes off. How do I express that?**

Use medium freedom, the Agent Skill style built on pseudocode or scripts with parameters. It fits when configuration affects behavior, when a preferred pattern exists and when some variation is acceptable. Give Claude a Python template in `SKILL.md` and invite it to adapt the code:

````markdown
## Generate report

Use this template and customize as needed:

```python
def generate_report(data, format="markdown", include_charts=True):
    # Process data
    # Generate output in specified format
    # Optionally include visualizations
```
````

Your two variables map onto the `format` and `include_charts` parameters. The three comments are placeholders that mark the stages: processing the data, producing output in the chosen format, and optionally adding visualizations.